Jetpost's team messaging lets a person working in Claude send a note, an update or a summary without leaving the chat. The message can be addressed to a single teammate or to the whole team. According to the plugin's listing in the Claude marketplace, it lands in each recipient's Jetpost inbox, and the recipients get notified. Jetpost itself is described as a shared inbox for a user, their team and their AI.